# Prefix check: definition and failure conditions

For Claude models with preserved thinking, such as `claude-opus-5-5` and `claude-haiku-5-5`, the prefix check validates a thinking block against its prefix, the content that precedes it in the request. A block fails in either of two ways. Something before it may have changed after Claude produced it. Alternatively, a thinking block that sat between others was left out or moved. Sessions and users play no part in the comparison, so the 400 error's phrase "bound to a different conversation" refers only to different earlier content.